**What does Anthropic say agentic coding changes for startup founders?**

In its November 17, 2025 article "How three YC startups built their companies with Claude Code," Anthropic argued that agentic coding tools like Claude Code were fundamentally changing how Y Combinator startups build and scale. It made three specific claims. Founders can ship products directly from the terminal. Development cycles compress from weeks to hours. Even non-technical founders can compete with established players from day one. Anthropic presented three startups it had spoken with, HumanLayer, Ambral and Vulcan Technologies, as demonstrations of that argument.